Before her team picks a place to keep agent transcripts, a tech lead named Oyelaran wants two answers: which library each option pulls in, and how much a passing test run on a laptop really shows.

The Claude Agent SDK for TypeScript has three reference `SessionStore` adapters, which are example classes that store session transcripts in a backend:

| Adapter | Client | Unit tests | Live tests gated by |
| --- | --- | --- | --- |
| S3 | `@aws-sdk/client-s3` | in-process mock | `SESSION_STORE_S3_*` |
| Redis | `ioredis` | in-process mock | `SESSION_STORE_REDIS_URL` |
| Postgres | `pg` | constructor only | `SESSION_STORE_POSTGRES_URL` |

The Postgres row matters most for her second question. Its unit tests cover only the constructor, so exercising that adapter against a database means setting `SESSION_STORE_POSTGRES_URL` and running the live tests. All three adapters are reference implementations that are not maintained as production code.